**From your own target to the bench: a sequence for Binder Gauntlet**

After a first run on the public sample target, the Binder Gauntlet guide (`binder-gauntlet/README.md` in `anthropics/life-sciences`) describes how to take the binder-design workflow further. Its advice can be laid out in stages.

**Stage 1: reuse the brief.** The same design brief is used, now with your construct, structures, reference panel and constraints.

**Stage 2: run the controls before the designs.** A screen that cannot tell the target's known partner from a shuffled sequence will say little about new designs. Where the known binders are antibodies, expect the screen to miss some of them.

**Stage 3: test selectivity and species cross-reactivity.** Supply a counter-target, meaning a close homologue that the binder must avoid, along with the orthologues your animal models need. Ask Claude to refold each shortlisted candidate against every one of them. Section 3 of the validation dossier holds the results, and each added chain brings about one more screen's worth of jobs.

**Stage 4: add physics-based and licence-gated checks.** Rosetta or FoldX energies, and dedicated predictors of aggregation, solubility and T-cell epitopes, are listed as "not checked" in the dossier until you add them to your image and to `TOOLS.md`, the file describing how each tool is called. From then on the skill uses them.

**Stage 5: hand over.** The team that runs expression and binding assays receives the surviving panel, the report, the dossier, the models and the controls. Two assay controls go with them: the binding-dead mutant that the dossier names for each lead, as the specificity control, and the natural partner, as a positive control. In the guide's view, a yes or no binding readout is the first result that means anything.